**Provider vs. deployer under the EU AI Act: how does Anthropic's ai-governance-legal plugin explain the difference?**

The plugin's cold-start-interview skill walks through these roles when a user isn't sure which applies. In its explanation, a provider develops an AI system, or has it developed, and places it on the EU market or puts it into service under its own name or trademark. Having someone else build the system therefore doesn't rule out the provider role.

A deployer uses an AI system under its own authority, other than for personal non-professional use. The skill notes that deployer is the most common role inside companies. It assesses both roles per AI system, so the same company can hold one role for one system and the other role for a second system.